# `preflight.py` in computer-use-best-practices

`computer_use/preflight.py` is the permission check in the computer-use-best-practices project of anthropics/claude-quickstarts. It checks two macOS permissions: Screen Recording and Accessibility. The project targets macOS only, and because its agent has full control of the mouse, keyboard and screen, running it outside a virtual machine is strongly discouraged.

```
computer_use/
  preflight.py          macOS Screen Recording / Accessibility permission check
```